**AWS SigV4 signing for List Session Thread Events on Amazon Bedrock**

AWS SigV4 signing authenticates Anthropic's example request to List Session Thread Events, the beta Claude Managed Agents endpoint on Amazon Bedrock. The request goes to the host `https://bedrock.$AWS_REGION.amazonaws.com`. In curl, `--aws-sigv4` turns on signing, `--user` passes the AWS access key ID and secret access key, and the `x-amz-security-token` header carries the session token:

```bash
--aws-sigv4 "aws:amz:$AWS_REGION:bedrock" \
--user "$AWS_ACCESS_KEY_ID:$AWS_SECRET_ACCESS_KEY" \
-H "x-amz-security-token: $AWS_SESSION_TOKEN"
```